Before every memory reorganization, a developer behind a travel-booking assistant copies the agent's notes elsewhere, fearing a crash could leave them half rewritten. With dreams in Claude Managed Agents (research preview), the job itself poses no such risk. A dream builds a new memory store from an existing store and past sessions, and it never deletes or modifies those inputs.

An interrupted run does leave something behind. If the dream ends as `failed` or `canceled`, its output memory store stays as it was when work stopped, holding partial contents. The developer can open it to inspect what had been produced up to that point. When the partial store has no further use, the developer cleans it up through the Memory Stores API.